**From Experiment Design to Deliverable: Phases 6 to 8 in Order**

The risk assessment skill in Anthropic's Bio-Research plugin guides Claude and a scientist through eight phases. The earlier ones list, score and mitigate a project's assumptions, and the last three lead to the written result.

**Phase 6, Go/No-Go Experiment Design.** Claude is told to help design decisive experiments for the 3 assumptions with the highest risk. Each design states exactly what question is tested, the most direct experiment possible even when it is crude, which result means "go", which means "pivot" or "stop", how soon it can run and what resources it needs. The guiding principle is to go straight to the critical experiment, because beginning with easy tasks leaves the risk points in place.

**Phase 7, Literature Validation.** Claude is told to search PubMed to help calibrate the risk assessments. Four kinds of evidence are sought. Precedents show that someone has done something similar, which reduces technical risk. Biological evidence about the system informs biological risk. Technical benchmarks show how well the methods work in practice. Adjacent successes show whether related problems have been solved.

**Phase 8, Revised Project Plan.** The analysis becomes a new plan, and one permitted outcome is choosing another project altogether. In the skill's words, the honest answer is sometimes "This has too many miracles", and learning this before investing years has value.

**Deliverable.** The work ends in a Risk Assessment Document of 2 pages. An Assumption Analysis Table and risk profile summary fill page 1, while page 2 holds the Risk Mitigation Plan.